An infrastructure agent builds container images by running shell commands through the bash tool. Each build takes minutes, and Claude gets none of that turn's tool results until it returns. The developer wants the agent to keep working during a build.

Async tools on the Messages API allow this on Claude Opus 4.8 and newer models: the application answers a call with `status: "running"` in its `tool_result` and sends the outcome later. Calls to Anthropic-schema client tools can't be async, though. That group includes the bash, text editor, memory and computer use tools. The solution is a custom tool for the slow commands, declared along with the wait tool that lets Claude pause for results:

```json
"tools": [
  { "name": "build_image", "description": "Build a container image. Takes minutes.",
    "input_schema": { "type": "object", "properties": { "service": { "type": "string" } }, "required": ["service"] } },
  { "type": "wait_20261101", "name": "wait" }
]
```